**`end_turn` on a thread can coincide with a budget pause**

`end_turn` on a `session.thread_status_idle` event does not prove that a Claude Managed Agents (beta) session is still under its spend cap. A thread reports `end_turn` when its final request both crosses the cap and completes its turn, while the session itself reports `budget_reached`. For that reason the session-level `stop_reason`, not the thread-level one, is the signal that the session paused at its budget.